**`.catch` on a Claude Code mod hook**

`.catch` attaches an error handler to one hook in a Claude Code mod. It is called on the registration that `on` returns, and the handler answers in the hook's place, which lets a blocking hook fail closed. In this JavaScript example, `guard` is your hook function:

```javascript
on('tool.call', { tool: ['Bash', 'Monitor'] }, guard).catch(async ($, e, next) => {
  if (next.called) return next(e)
  return { deny: 'The command guard failed, so this command was not run: ' + next.error.kind }
})
```

`next.called` reports whether `guard` had called `next` before failing. `next.error.kind` gives the reason the handler was asked, such as `'throw'` or `'timeout'`.